**Wingman was Bito's first product, wasn't it?**

No. Bito's first innovation was its AI Code Review Agent, and Bito Wingman came afterward as one of the company's more advanced tools. In Anthropic's case study on Bito, CEO Amar Goel said the AI Code Review Agent "completes a detailed code review like a human." He described Bito Wingman as "a coding agent that understands complex commands and acts on your behalf." The order ran from a tool that reviews code to an agent that carries out commands for the developer. Both tools are built on Claude.